# Troubleshooting Compliance API keys

These entries cover the two key types of the Claude Compliance API: Compliance Access Keys, created in claude.ai, and Console Admin API keys, created in the Claude Console.

### The API page is missing in claude.ai, or no compliance scopes are offered

Two causes are possible. Your role may be unable to create Compliance Access Keys, a task for the primary owner or an organization owner. Otherwise, the Compliance API has not been enabled for the organization, and that step must come first.

### A Console Admin API key cannot read the Activity Feed although the Compliance API is on

Compare the key's creation date with the date of enablement. The key receives `read:compliance_activities` only if it was created while the Compliance API was on for the organization. An older key never picks up the scope, so create a new one.

### A Console Admin API key cannot reach Safety Cases or Safety Notices

The same timing rule applies. The key must have been created while the Safety Cases API was available to the organization.

### A Console Admin API key gets 403 Forbidden on chats or files

This is expected. Within the Compliance API, the key can reach the Activity Feed, Safety Cases and Safety Notices. Any endpoint requiring a different scope answers 403 Forbidden. Reading chats and files takes a Compliance Access Key with `read:compliance_user_data`, which only organizations in a Claude Enterprise tenant can create.

### A Compliance Access Key has the wrong scopes

Scopes cannot be edited once the key exists. Create a replacement with the scopes you want, then delete the old key.